Suppose your script for the bar at the bottom of Claude Code is still working when the permission mode changes or `/compact` finishes. That event triggers a new update, and the unfinished run does not get to complete. This is how the status line treats overlap: any script still in flight when a new update triggers is canceled by Claude Code.